**Q: My host program crashed while a sandboxed build was going, and `srt-win exec` exited with 26. What does that mean, and is the build still running somewhere?**

The build has been stopped. In Anthropic Sandbox Runtime (srt) on Windows, a sandboxed command does not outlive its session. `srt-win exec` watches the process that started it, and if that process ends while the command runs, because it was killed or crashed, the command and everything it started are terminated at once. `srt-win exec` then exits **26**, which `parseWindowsSandboxError` reports as `session_ended`. As a result, "no session is running" also means that no sandboxed process is.